The Zoom plugin is a Claude plugin for planning, building and debugging Zoom integrations. It lives in Anthropic's knowledge-work-plugins repository on GitHub, in the directory `partner-built/zoom-plugin`. Among its skills is meeting-sdk, whose reference files include one titled Breakout Rooms, stored at `skills/meeting-sdk/references/breakout-rooms.md`. That reference covers the SDK APIs for creating, managing and controlling breakout rooms, the Zoom feature that allows a host to split meeting participants into smaller groups.